**How long should my MCP server hang on to a finished task's result?**

*I run a remote MCP server for Claude Code. Long jobs come back as MCP tasks, and I delete each record the moment the job ends. Is that fine?*

No, keep a finished task's result for at least an hour, and longer if you can. With MCP (Model Context Protocol) tasks, your server answers a `tools/call` with a task object, and Claude Code polls `tasks/get` for the outcome. A person can exit Claude Code while a remote server's task is still running and resume the session later. At that point Claude gets the result only if your server still knows the task. A record deleted at completion leaves the resumed session with nothing to retrieve.